The callmemcp component of CallMeMCP Phone, a plugin in the Claude marketplace, is described in the listing as calling or texting the user's own phone through CallMeMCP when the user asks for it. The listing gives three sample requests: "call me", "text me when it's done" and "ring me if you get stuck".